A proposal about finding a Model Context Protocol (MCP) Server Card through a well-known URL or through resource-based discovery falls to the same group as an SEP (a specification proposal) or extension describing what the card is and how its document is formatted. Guidance and specification sections for people who write Server Cards, and for those who consume them, belong there too. All of these items are in scope for the MCP Server Card Working Group.